**Code review: a Python file-fixing assistant**

The change under review adds Claude's text editor tool, which lets Claude view and edit text files, using the Anthropic Python SDK. The submitted code is this request, with no handling after it:

```python
client = anthropic.Anthropic()

response = client.messages.create(
    model="claude-opus-5-6",
    max_tokens=1024,
    tools=[
        {
            "type": "text_editor_20250728",
            "name": "str_replace_based_edit_tool",
            "max_characters": 10000,
        }
    ],
    messages=[
        {
            "role": "user",
            "content": "There's a syntax error in my primes.py file. Can you help me fix it?",
        }
    ],
)

print(response)
```

**Approved: the tool definition.** The entry sits in the `tools` array of the Messages API call, carries the name `str_replace_based_edit_tool`, and uses the versioned type `text_editor_20250728`.

**Blocking: the workflow ends after its opening exchange.** Printing the response leaves most of the six steps undone. The full sequence is the request with tool and prompt, a `view` command from Claude, the application's reply with the contents, a possible edit command, the application's edit and reply, and finally Claude's full account of its findings and changes. Please continue the conversation after each command.

**Blocking: no command handlers.** The application needs code for all four commands, namely `view`, `str_replace`, `create` and `insert`.

**Blocking: truncation is configured but not implemented.** Setting `max_characters` to 10000 places a duty on our side. The `view` handler has to trim file contents to that length before they are returned to Claude.